Lena, a site reliability engineer, is drawing up a traffic map for her team's self-hosted Claude Code setup. Runners start on demand, and all of them send their traffic through a proxy in the company network. She notices that one component still talks straight to Anthropic and suspects a misconfiguration.

If that component is the orchestrator, the behavior is expected. The orchestrator is an optional part of a self-hosted environment that starts on-demand runners. In an environment with a self-hosted Agent Proxy (public beta, requires Claude Tag), the orchestrator polls Anthropic directly and not through the proxy.

Runners behave differently: by default they register and poll through the proxy, and their sessions send requests to it. Lena's map should show two paths to Anthropic, one from the proxy and one from the orchestrator, with the runners' egress rule limited to the proxy.